Shoppers who have not yet bought may have open questions about Shop Pay, discount codes or product variants, for example a size that is unavailable. The Shopify Customer Support by Chatway plugin for Claude includes a skill that locates such unresolved questions in Chatway, sorts them into groups according to what is blocking each customer, and drafts follow-ups. It is named `chatway-shopify-pre-purchase`.